**Q: On Bedrock, who runs Enterprise Frontier Safeguards, and who ends up holding the data?**

On Amazon Bedrock, AWS operates Enterprise Frontier Safeguards (EFS), the automated safety monitoring for detecting misuse of AI. The customer connects its own Amazon S3 bucket. Once that is done, prompts and responses stay within the AWS boundary, in storage the customer controls. Findings from the monitoring go to the customer's own team. Neither Anthropic nor AWS retains the customer's data.

When Anthropic described this arrangement at AWS re:Invent, EFS was in public beta for eligible customers and did not cover Claude Managed Agents sessions.